"Who decides which of our build pipelines may act as which machine identity?" A new platform engineer asks this at a company that makes music-practice software. The arrangement was set up by someone who has since left, and she wants to manage it programmatically from now on.

On Claude Platform this work belongs to the WIF Admin API, which is documented among the Admin API pages for organization management. It manages three kinds of object: service accounts, federation issuers and federation rules. When her task involves any of those three, this is the API to use, and its page explains how each one is managed:

```bash
curl https://platform.claude.com/docs/en/manage-claude/wif-admin-api.md
```

The URL ends in `.md`, so the response arrives as Markdown that she can read in her terminal.